**Q: Writing a parser for the Claude API role list. Does it return a bare array?**

It returns an object that wraps the array. The List RBAC Roles endpoint, `GET /v1/organizations/rbac_roles`, which is open to Claude Enterprise organizations only, responds with three top-level fields:

- `data`: an array of RBACRole objects, one per role
- `has_more`: a boolean that says whether more results exist beyond this page
- `next_page`: a string or null, holding the opaque cursor for the next page

Read the roles from `data`, and make your type for `next_page` nullable. When you want the following page, send the `next_page` value as the `page` query parameter.